Two colleagues at a ski resort operator compare screens while preparing an internal shift-handover assistant. They wonder whether an option they can't select and an option they can't see at all are the same problem.

They're different cases when you set up Enterprise Frontier Safeguards (EFS, in beta) on Claude Platform on AWS. If the Claude Console shows the **Enterprise Frontier Safeguards** card with an **Ineligible** badge, read the badge's tooltip, which gives the reason and says what to do. One known cause is an existing workspace on **Legacy ZDR** (a Legacy Zero Data Retention arrangement); such an organization needs a new workspace, with the card selected as the workspace is created.

If the Claude Console hides the card altogether, contact your Anthropic account team.